**Q: I keep raising `MCP_TIMEOUT` and my HTTP MCP server still times out when Claude Code starts. The server is definitely up. Should I go even higher?**

Check your Claude Code version before trying a larger number. Before v2.1.299, some connections to HTTP MCP servers that were up timed out at startup regardless of `MCP_TIMEOUT`, the environment variable that sets the startup limit in milliseconds. A bigger value doesn't help with those connections.

If you run a version older than v2.1.299 and a working HTTP server still times out after you raise the limit, for example with this command, update Claude Code:

```bash
MCP_TIMEOUT=120000 claude
```

To confirm that the server is reachable from your machine, run `curl -I` on its URL (`curl.exe` in PowerShell).